In-house users of Anthropic's claude-for-legal privacy-legal plugin see no matter handling by default, because `Enabled` under `## Matter workspaces` in the practice-level CLAUDE.md is `✗` and practice-level context is used. Once workspaces are turned on without an active matter, the user is prompted: "Which matter is this for? Run `/privacy-legal:matter-workspace switch <slug>` or say `practice-level`." The `pia-generation` skill, which drafts Privacy Impact Assessments, performs this check as part of establishing matter context.